**Incident review: an update that looked as if it had failed**

*What happened.* An engineer used the Python SDK and the Claude Rate Limits API, with an Admin API key, to change a workspace's overrides (its own stored limits) on the Claude Opus 5.5 group, which also covers Claude Opus 5.6:

```python
import anthropic

client = anthropic.Anthropic()

entry = client.organization.workspaces.rate_limits.update(
    "rlt_01NwFawrTvAijwqn8AjKVBPS",
    workspace_id="wrkspc_01JwQvzr7rXLA5AGx3HKfFUJ",
    limits=[
        {"type": "requests_per_minute", "value": 2000},
        {"type": "input_tokens_per_minute", "value": None},
    ],
)
```

The positional argument is the rate limit ID. The call set requests per minute to 2,000, up from 1,000, and cleared the override on input tokens per minute. Three observations led the engineer to report a failure, and each was expected behavior.

*The response showed one limiter instead of two.* The update returns the group's entry, of type `workspace_rate_limit`, shaped like one item of `data` in the workspace list response. Its `limits` holds the overrides that remain on the group. A cleared limiter type drops out, and clearing the last override leaves `limits` empty.

*An immediate list request still showed 1,000.* A list request sent right after an update may not reflect it yet. The update's own response does include the changes the request made.

*Traffic was still held to 1,000 requests per minute ten minutes later.* Workspace limit changes take effect within about an hour, and the earlier values govern the workspace's requests in the meantime.

*Actions.* The team's script now confirms a change by reading `entry.limits` from the update response, and planned traffic increases start at least an hour after the limit is raised.